A marketing agency's repository holds dozens of skills, but Tom's newsletter agent should use only two of them. He tried a pattern like `"news-*"` and got an error before anything started.

The `skills` option in the TypeScript Agent SDK limits the main agent's skills. It takes either `'all'`, which enables every discovered skill, or a list of skill names. The names must be exact. On Agent SDK v0.3.221 or later, the SDK rejects malformed and wildcard-form names with an error before it starts the Claude Code process, which explains what Tom saw.

One more rule matters if he also restricts tools: when `tools` is passed, `'Skill'` must be in that list.

```typescript
options: {
  skills: ["news-draft", "news-proofread"],
  tools: ["Bash", "Skill"],
}
```